A product analyst has been asked to find evidence that changing an app's underlying model can shift how users feel about generated designs. Mutiny, a startup whose AI agents create branded pitch decks, deal rooms and business cases, offers one measured case. It made Claude Opus its default model in late January 2026. After that change, Mutiny measured a 3x improvement in design satisfaction, as reported in Anthropic's case study of the company. The analyst should note where the number comes from: it is Mutiny's own measurement, taken from in-app asset quality ratings given by users. It is separate from Mutiny's internal design benchmark, in which a different large language model judged screenshots of the output.